Built-in citations on the Claude API have two trust advantages over a prompt that asks Claude to cite its sources. First, the API parses each citation into a defined response format and extracts `cited_text`, the quoted passage, directly, so every citation is guaranteed to point validly into the documents you provided. Second, in Anthropic's evaluations the feature was significantly more likely than purely prompt-based approaches to cite the most relevant quotes. Prefer it whenever readers will depend on the references.